**Reach of Domain allowlist and Additional allowed domains**

**Domain allowlist** and **Additional allowed domains** are settings on Claude Team and Enterprise plans, and their effect goes beyond Claude Science code in the cloud. They also apply to Cowork tasks and to the virtual machine on members' computers. If members use a package mirror there, keep the mirror's host in **Additional allowed domains**. An Owner sets **Domain allowlist** in **Organization settings > Capabilities**.